**Stop and Escape in the Claude Code VS Code extension**

Stop and Escape were narrowed in scope in the VS Code extension with Claude Code 2.1.286 (September 30, 2026). After the change, either one ended only the current turn. Background agents were left running, and the place to halt them became the agent map, where they can be stopped one by one.